"Common Mistakes to Avoid" is a seven-item list in the sample REFERENCE.md of the applying-brand-guidelines skill in Anthropic's claude-cookbooks repository, written for the fictional Acme Corporation. The mistakes are using a generic blue instead of Acme Blue #0066CC, stretching the logo rather than maintaining its aspect ratio, going outside the approved palette, mixing font families, leaving the logo off the first page, using a date format other than "Month DD, YYYY", and inconsistent decimal places. For that last item, currency takes 2 decimal places and percentages take 1.